C# and Go developers working with skills (reusable agent expertise) in Claude Managed Agents (beta) start each field name with a capital letter: `Skills`, `Type`, `SkillID`, `Version`, and `DisplayName`. Java and PHP agree on `displayName` but differ on the identifier, with `skillId` in Java and `skillID` in PHP. All of these are SDK spellings of the fields otherwise written `skills`, `type`, `skill_id`, `version`, and `display_name`.